Handmade candles sell better with good scent descriptions, so Imani wants her shop's TypeScript admin script to draft them. She needs the shortest path from a question to readable output in the terminal.

The Messages API, called through the Anthropic TypeScript SDK, does this in two steps. First, `client.messages.create` is awaited and its result saved as `message`. The argument is one object with `model`, `max_tokens` and `messages`, where each message has a `role` and `content`. Second, a loop over `message.content` logs the text blocks. Here is the Claude API quickstart's pattern with Imani's question:

```typescript
import Anthropic from "@anthropic-ai/sdk";

const client = new Anthropic();

const message = await client.messages.create({
  model: "claude-opus-5-6",
  max_tokens: 1000,
  messages: [{ role: "user", content: "Describe a cedar and fig candle." }]
});

for (const block of message.content) {
  if (block.type === "text") {
    console.log(block.text);
  }
}
```

The `block.type === "text"` test comes before `block.text` is read.